**The IMPACT/TIMELINE/HYPOTHESIS/NEXT STEPS template**

The starter system prompt in the SRE agent breakout of Anthropic's `agent-sdk-workshop` includes a structured output template for the agent's answers. It has four parts: IMPACT, TIMELINE, HYPOTHESIS and NEXT STEPS. As an experiment, the workshop suggests deleting the template from the prompt and checking whether the agent's output on the mock checkout incident gets muddier.